`/ip-legal:clearance` is a first-pass trademark triage in the ip-legal plugin of Anthropic's claude-for-legal repository, and it states plainly that it does not substitute for a set of professional searches. The searches it names are a TESS search, a state-registry search, a common-law search, an international search, a watch-service check and a design-mark search. Running the skill does not cover any of these, even when its result is "no obvious conflicts."